Lena is writing the very first function of her Linux meeting bot. She wants the Zoom library started in English, with logging on, and she wants to know if startup failed.

The Zoom Meeting SDK for Linux is initialized by including `zoom_sdk.h`, using `USING_ZOOM_SDK_NAMESPACE`, filling an `InitParam` and calling `InitSDK(initParam)`. That call returns an `SDKError`, which is compared with `SDKERR_SUCCESS` to detect a failure. The example in the Zoom plugin for Claude sets `strWebDomain` and `strSupportUrl` to "https://zoom.us", `emLanguageID` to `LANGUAGE_English`, and both `enableLogByDefault` and `enableGenerateDump` to true:

```cpp
#include "zoom_sdk.h"

USING_ZOOM_SDK_NAMESPACE

void InitMeetingSDK() {
    SDKError err(SDKERR_SUCCESS);
    InitParam initParam;

    initParam.strWebDomain = "https://zoom.us";
    initParam.strSupportUrl = "https://zoom.us";
    initParam.emLanguageID = LANGUAGE_English;
    initParam.enableLogByDefault = true;
    initParam.enableGenerateDump = true;

    err = InitSDK(initParam);
    if (err != SDKERR_SUCCESS) {
        std::cerr << "Init meetingSdk:error" << std::endl;
    }
}
```

Initialization is the first step of the workflow, ahead of authentication.